# Which attribute answers which question: multiagent fields in `anthropic_beta_agents`

The `anthropic_beta_agents` data source of the Anthropic Terraform provider (public beta) reports each agent's orchestration settings under `items.multiagent`. That attribute is null when the agent is single-threaded. All the attributes below are read-only.

**Which agents may a coordinator spawn?** Read `items.multiagent.coordinator.agents`. It is the only attribute of `coordinator`, an Attributes List of agents that the coordinator may spawn as session threads, with each resolved to a specific version.

**Can the session's primary thread consult an advisor model, and which one?** The setting is `items.multiagent.multiagent_20261001.advisor`. Its `enabled` block contains `model` (String), the advisor model id.

**Which saved agents, at which versions, are available as subagents?** Use `items.multiagent.multiagent_20261001.subagents.enabled.predefined_agents`, where every entry gives an `id` (String) and a `version` (Number).

**Are there details under the subagent setting for inline agents?** There are none below the top level. `subagents.enabled.inline_agents` has `disabled` and `enabled` nested attributes, and neither one lists attributes of its own.

**Can the plan of a workflow run define its own unsaved agents?** See `inline_agents` under `items.multiagent.multiagent_20261001.workflows.enabled`. It states whether a run's plan can define inline agents, which are not saved.

**Which saved agents can a run's plan use?** The second and last attribute of `workflows.enabled` is `predefined_agents`, an Attributes List of saved agents available to the plan, each resolved to a specific version.